A law-firm associate handles patent checks for several clients and wants each client's files kept apart.

The fto-triage skill (freedom-to-operate triage) in Anthropic's ip-legal plugin, from the claude-for-legal repository, checks `## Matter workspaces` in the practice-level CLAUDE.md. Workspaces are disabled by default for in-house users. When they are enabled with no active matter, Claude asks the user to run `/ip-legal:matter-workspace switch <slug>` or say `practice-level`. Outputs go to:

```
~/.claude/plugins/config/claude-for-legal/ip-legal/matters/<matter-slug>/
```

The skill says never to read another matter's files unless `Cross-matter context` is `on`. It notes that patent FTO matters are particularly common candidates for clean-team or heightened confidentiality at matter-open, and it respects the confidentiality marking in the matter's `matter.md`.